**Q: I'm pretty new to systematic trading and wondering whether Keel is worth connecting to Claude. What can I actually do with it day to day?**

Keel, a Claude plugin for Hyperliquid crypto perpetual futures (perps) strategies, names five things you can do with it. You can build and edit strategies by describing them. You can backtest them, meaning test them on historical data, and compare runs side by side. If you would rather not begin from a blank page, you can start from a verified strategy in the Keel library. You can keep notes on strategies and share a result by link. Finally, you can see how the strategies you run in Keel are doing. Starting and stopping those strategies happens in the Keel web app.